"Default effort" in a Claude model's specifications is the value that the effort parameter takes by default on the Claude API. Effort steers adaptive thinking, the mode in which the model decides how much to think. Claude Mythos 5.1 lists `high`, for example, and Claude Opus 5.6 lists `medium`. When a model has no default effort value at all, it does not support the parameter.